When two different outcomes collapse into one score, an eval comparing Claude prompts or models can report numbers that point the wrong way. A case that broke because of infrastructure may be logged like a real miss, and a case that produced no answer may be logged like a negative one. Since both mix-ups can actively mislead, an audit ranks them at the highest severity, under the names "infra errors scored as failures" and "no answer conflated with negative".